To see how an OpenTelemetry destination handles traces, a Terraform configuration needs four pieces of information: what the spans contain, whether traces are delivered at all, the URL they are posted to, and the per-span content size limit. The Anthropic Terraform provider reports these as `content_mode` (String), `enabled` (Boolean), `endpoint_url` (String) and `max_content_bytes` (Number). All four are read-only and sit under the `traces` attribute of the `anthropic_telemetry_destination` data source.